**Q: Who moderates under the claude-code-playground code of conduct, and can they delete things?**

Community leaders do, and they can. The Code of Conduct of anthropics/claude-code-playground makes them responsible for clarifying and enforcing the standards of acceptable behavior. It says they will take appropriate and fair corrective action in response to any behavior that they deem inappropriate, threatening, offensive or harmful. They also have both the right and the responsibility to remove, edit or reject comments, commits, code, wiki edits, issues and other contributions that are not aligned with the Code of Conduct. Leaders will communicate the reasons for moderation decisions when appropriate.